# Pipeline Specification: Three CI Jobs for Publishing Claude Enterprise Plugins

This specification covers a continuous integration (CI) pipeline that releases plugins to a Claude Enterprise organization through the Plugins API, using plain HTTP calls.

| Job | When it runs | Call |
| --- | --- | --- |
| First publish | The plugin does not exist yet | `POST /v1/organizations/plugins` |
| New version | The plugin exists and its files changed | `POST /v1/organizations/plugins/{plugin_id}/versions` |
| Promote or roll back | A release owner picks the version members should get | `POST /v1/organizations/plugins/{plugin_id}` |

The third path chooses which version members are served. It also answers `GET`, which looks the plugin up, and `DELETE`, which deletes the plugin, so the job's HTTP method deserves a careful look in review.

**Scope.** All three jobs send `POST`, and `POST` and `DELETE` endpoints accept `write:plugins`. A verification step that issues a `GET` calls an endpoint that accepts `read:plugins`. One Enterprise Admin API key can hold both scopes. Some endpoints accept other scopes as well, and two further scopes allow reads.

**Headers.** The pipeline uses neither an SDK nor the `ant` CLI, which would send `anthropic-version` automatically. Each request therefore sets `x-api-key` and `anthropic-version: 2026-10-21` itself. A request with a JSON body adds `content-type: application/json`.

**Credential handling.** The key never enters the repository and is not shared. The jobs take it from the `ANTHROPIC_API_KEY` environment variable, the same variable that Anthropic's Plugins API examples read. Because the key belongs to the organization, the pipeline keeps running if the person who created the key leaves.